`--add-dir` is the way to let read-only git commands run without prompts in another repository, as of Claude Code 2.1.325. That version changed such commands to ask first in any repository that is neither the project's own nor one the user has trusted. Naming the repository with `--add-dir` removes the prompts, while listing it in the `additionalDirectories` setting does not.